Giving each use case its own workspace was possible at Rakuten because the platform underneath supported multiple environments, said Yusuke Kaji, General Manager of AI for Business. Employees reached the agents through Slack, Microsoft Teams and a Kanban-style task system of Rakuten's own, creating and assigning tasks while colleagues shared the workspace and resulting artifacts. The platform providing those multiple environments was Claude Managed Agents from Anthropic.